**Why a retrieved vault credential omits sensitive values in the Claude API**

A developer who fetches a credential from a vault through the Claude API gets a description of it with the sensitive fields absent, because responses never include them. This applies to the beta call `GET /v1/vaults/{vault_id}/credentials/{credential_id}`, known as Retrieve a Credential. The object in the reply, which stands for one credential kept in a vault, is called `BetaManagedAgentsCredential`.